**I'm an ops manager with no lawyer yet. If I tell the subpoena-triage skill no attorney has reviewed our subpoena, what do I get?**

Anthropic's subpoena-triage skill in claude-for-legal tells Claude to generate a one-page brief for you to bring to an attorney. It covers the subpoena type, issuing authority, deadlines, scope of what's sought, objections and their strength, privilege and burden issues, proposed response posture, what could go wrong and what to ask.

For finding a lawyer, the skill names your professional regulator's referral service as the fastest starting point: the state bar in the US, the SRA or Bar Standards Board in England & Wales, the Law Society in Scotland, Northern Ireland, Ireland, Canada or Australia, or your jurisdiction's equivalent.